**Sign in again** is the prompt that Claude Desktop on 3P with Amazon Bedrock shows when in-app AWS sign-in has lost its valid token. It appears in two cases: the IAM Identity Center token that the app stored has expired, or that token has been revoked. Clicking the prompt reopens the AWS access portal in the browser, so the user re-authenticates without needing a terminal.